**FAQ: the `sensitivity_labels` object in Inference hooks**

Inference hooks, available only to Claude Enterprise organizations, send signed requests to an AI security server that returns allow or deny. With file checks (beta) and **Check files** on, a covered upload arrives as a file frame, and `file.sensitivity_labels` reports what Anthropic found when it looked for Microsoft Purview sensitivity labels (MIP labels).

**Which values can `type` take?**
There are four: `found`, `unreadable`, `not_applicable` and `not_checked`. Only `found` carries `labels`. Only `unreadable` and `not_checked` carry `reason`.

**Is the first entry in `labels` the most important one?**
No. The list holds 0 to 16 labels in no set order, so check every entry. An empty list means that Anthropic found no label.

**Why does a screenshot arrive as `not_applicable`?**
Anthropic doesn't read labels from that kind of file. Images and text files are examples, and this value has no `reason` field.

**Does `not_checked` mean that the file is unlabeled?**
It means only that Anthropic didn't read the labels or that the read didn't finish. The `reason` narrows it down:

- `time_limit`: the read ran out of time. Anthropic waits 1 second for labels.
- `failed`: the read failed, Anthropic skipped it, or Anthropic couldn't rely on the answer.
- `not_supported`: the upload route doesn't read labels.
- `null`: no other reason fits.

**Do labels disappear when the file itself isn't sent?**
They don't. `sensitivity_labels` is independent of whether `file.content` holds the file. When `content.type` is `not_sent`, your server applies its own policy to the rest of the frame, which can mean deciding from the labels alone.